An on-call engineer, Luis, wants his status board to show, for every token issuer in his Anthropic organization, whether recent polls have been failing, when the last fetch happened and when the next poll is due.

The Claude API's List Federation Issuers endpoint (`GET /v1/organizations/federation_issuers`) is the place to look. In its example response, an issuer carries a nested `poll_status` object with three fields:

```json
"poll_status": {
  "consecutive_failures": 0,
  "last_fetched_at": "2019-12-27T18:11:19.117Z",
  "next_poll_at": "2019-12-27T18:11:19.117Z"
}
```

Luis can read `consecutive_failures`, `last_fetched_at` and `next_poll_at` from the issuers in the `data` array and display them as columns. His board must authenticate with an OAuth access token that has the `org:admin` scope, because the endpoint does not accept Admin API keys.